A museum exhibit designer on a paid plan finds a long list of files holding her project back on claude.ai/design. She is tempted to start deleting things until it goes through.

Before fixing files that block a standalone Claude Design project from moving to Claude, she should download the project so she keeps a copy of anything she removes. Each reason then has its own fix:

- Too large for an artifact: shrink or remove them. The list shows each file's size and the limit.
- With a name an artifact can't use: rename them.
- A kind an artifact can't hold: convert or remove them.
- Can't be opened: save them again, or remove them.
- With characters that can't be read: fix or remove them.
- Can't go in an artifact: remove them.

Fixing files requires a paid plan.